### `withMiddleware()` and `delivery_health.traces` in PHP SDK 1.20.0

`withMiddleware()` was added to the client's `RequestOptions` in version 1.20.0 of the Anthropic PHP SDK (anthropic-sdk-php), released on 2026-12-10. The same release added `delivery_health.traces` to telemetry destinations, in the beta resource. Version 1.22.0 (2026-12-16) later removed deprecated fields from beta telemetry destinations and directed callers to read `last_error`, `last_error_at` and `last_success_at` under `delivery_health.traces` instead of directly under `delivery_health`.